**Briefing: Plaid Developer Tools in the Claude marketplace**

Plaid Developer Tools is a plugin with a listing in the Claude marketplace on claude.com, at https://claude.com/marketplace/plugins/plaid. It is meant for developers who work on a Plaid integration, and its tagline gives its purpose in one line: "Monitor, debug, and optimize your Plaid integration". The listing carries an "Add to Claude" link that opens in a new tab.

**What the plugin is for.** According to the listing, the plugin "Enables developers to build agents that fetch Plaid Link conversion insights, usage metrics, and Item diagnostics using the Anthropic API." That sentence names the intended users, who are developers, and the thing they build, which is an agent. It also states that the Anthropic API is the interface used, and it lists three kinds of information that such an agent can fetch:

1. Conversion insights for Plaid Link.
2. Usage metrics.
3. Diagnostics for an Item, a term that the listing writes with a capital letter.

**Which tools it includes.** Under the heading "Tools", the marketplace page lists four names, and every one of them starts with the prefix `plaid_`:

- `plaid_debug_item`
- `plaid_get_link_analytics`
- `plaid_get_usages`
- `plaid_list_teams`

The tools appear on the page by name alone, in the order shown here.